`kane-failure-triage` is one of the skills in Kane CLI Agent Tests, a Claude marketplace plugin. Its description limits its use to cases where the user asks to fix, debug or triage a failing or flaky test of the end-to-end, UI, browser, Playwright, Cypress or Kane CLI kind, or a red build caused by such a test. The skill classifies the failure first.